Two request budgets or one? For session data in the Claude Enterprise Compliance API, the answer depends on the endpoint family being called. Requests to the remote session endpoints fall under an additional, second budget. Listing on-machine sessions, fetching one session's metadata, or reading its transcript is exempt from that budget and draws solely on the rate limit shared across the Compliance API. The exempt group is the set of three local session endpoints.